A bakery owner has been turned down by two banks and has nobody experienced to ask for business advice. She wonders whether any lender is set up for people in her position.

Pacific Community Ventures (PCV) is one such organization. PCV, the subject of a Claude customer case study, is a small, nonprofit, mission-driven community lender in North America. It backs small business owners who can't access capital or quality mentorship from traditional banks. Its goal is to create good jobs in the communities it serves.

PCV's work runs two ways. It conducts research that centers the workers and owners behind the numbers, and it moves capital to entrepreneurs whom conventional finance overlooks. CEO and President Bulbul Gupta describes PCV as "a nonprofit responsible small business lender."